**Following one request from your code to the network in the Anthropic Python SDK**

Middleware in the Anthropic SDK is code that runs before a request is sent and again after the response arrives. This walkthrough traces one call made with three customizations: a client-wide logger, a timer added for one request, and a custom HTTP client.

```python
import time
from anthropic import Anthropic

def logger(request, call_next):
    print("log out")
    response = call_next(request)
    print("log back")
    return response

def timer(request, call_next):
    start = time.perf_counter()
    response = call_next(request)
    print(time.perf_counter() - start)
    return response

# my_http_client is an HTTP client that your application built earlier.
client = Anthropic(middleware=[logger], http_client=my_http_client)

message = client.with_middleware(timer).messages.create(
    model="claude-opus-5-6",
    max_tokens=1024,
    messages=[{"role": "user", "content": "Hello, Claude"}],
)
```

*First stop: the logger.* It prints "log out". The client's own middleware is outermost, because Python places middleware added for one request after it. Every SDK does this except C#, where you set an entirely new handler list for the request and the handlers follow that list's order.

*Second stop: the timer.* It starts its clock and calls `call_next(request)`.

*Third stop: the HTTP client.* Only now does `my_http_client` receive the request. A replacement client sits behind the whole chain and gets the request once all "before" code has run, so it skips no middleware. Python accepts the replacement as `http_client` at client creation. The matching setting is `fetch` in TypeScript and `HttpClient` in C#.

*The return trip.* The response passes through the timer, which prints the elapsed time, and then the logger, which prints "log back". Each middleware wraps the one after it, so whichever comes first in the order handles the request first and the response last.